**Deleting a client-builder helper**

Six small Python jobs at a bike-rental company each carry a copied function that reads IDs from the environment and assembles Claude API credentials. All of them run as EKS pods.

With Workload Identity Federation (WIF), where a pod exchanges its Kubernetes token for Claude API access, that helper is unnecessary. The Anthropic SDK reads the federation environment variables automatically. Set them in the Pod spec:

```yaml
env:
  - name: ANTHROPIC_IDENTITY_TOKEN_FILE
    value: /var/run/secrets/anthropic.com/token
  - name: ANTHROPIC_FEDERATION_RULE_ID
    value: fdrl_...
  - name: ANTHROPIC_ORGANIZATION_ID
    value: 00000000-0000-0000-0000-000000000000
  - name: ANTHROPIC_SERVICE_ACCOUNT_ID
    value: svac_...
  - name: ANTHROPIC_WORKSPACE_ID
    value: wrkspc_...
```

Once these five are set, construct the client with no arguments:

```python
import anthropic

client = anthropic.Anthropic()
```

`ANTHROPIC_WORKSPACE_ID` is required when the federation rule covers multiple workspaces. The pod still needs a token projected with the audience `https://api.anthropic.com` at the file path given.